**Upgraded the Anthropic Python SDK, now getting `AttributeError: 'Beta' object has no attribute 'prompt_caching'`. Fix?**

Remove the beta prefix from the call. This error typically shows up after an SDK upgrade or when code comes from an outdated example. Prompt caching, the Claude API feature that reuses already-processed prompt prefixes, is available directly on `client.messages`.

The call that triggers the error looks like this:

```python
client.beta.prompt_caching.messages.create(**params)
```

Replace it with:

```python
client.messages.create(**params)
```

In the Messages API you still opt in to caching with `cache_control`. The easiest way is to include `cache_control={"type": "ephemeral"}` at the top level of the request, which turns on automatic caching.